**Q: My Zoom app already has `phone:read:call_pickup_group:admin`. I assume that's also the scope for listing all the call pickup groups, right?**

No, listing has a scope of its own. In the granular OAuth scopes reference of the partner-built Zoom plugin in anthropics/knowledge-work-plugins, the Zoom Phone endpoint "List group call pickup objects" is mapped to `phone:read:list_call_pickup_groups:admin` or `phone:read:list_call_pickup_groups:master`. The scope you have, `phone:read:call_pickup_group:admin`, is the one shown for "Get call pickup group by ID", which fetches a single group. The names differ in two places: the list scope adds a `list_` prefix and uses the plural `call_pickup_groups`. An app that lists the groups and also fetches one by ID needs both read scopes.